**I passed `--marketplace` with a new source when installing a Claude Code plugin, expecting it to overwrite my old marketplace of the same name. Instead I got an error. Why?**

Claude Code doesn't replace the marketplace in that case. When you use `--marketplace <source>` on the plugin install command, in a session or from your shell, Claude Code fetches the catalog from that source. If the catalog has the same name as a marketplace you already added from a different source, Claude Code keeps the existing marketplace and the plugin isn't installed. The message looks like this:

```text
Marketplace "acme-tools" is already added from a different source (github:acme/plugins). To use this source instead, remove that marketplace first with /plugin marketplace remove acme-tools.
```